**`DELETE /v1/memory_stores/{memory_store_id}` (Claude API, beta)**

`DELETE /v1/memory_stores/{memory_store_id}` is the beta Claude API endpoint named Delete a Memory Store. It removes the memory store whose ID appears in the path. The deletion reaches beyond the store object itself: every memory in the store and every memory version is deleted along with it. The operation can't be undone.

```
DELETE /v1/memory_stores/{memory_store_id}
```